The data pipelines of a clinical-nutrition service run on Google Cloud, and a developer is adding Claude to turn dietitians' patient notes into meal guidance. Two Claude offerings on that cloud have nearly identical names, and the developer cannot tell whose retention rules apply.

The words in parentheses decide it. Claude Models on Google Cloud (Anthropic managed) follows the same data retention policy as the first-party Claude API. On it, zero data retention (Legacy ZDR) is available on request from an Anthropic account representative, and HIPAA readiness applies to the eligible features that the platform supports. Because the notes contain protected health information, HIPAA readiness is the arrangement this service needs. On Claude Models on Google Cloud (Google managed), the cloud provider is the data processor, and its own retention and compliance documentation governs.